**A head start for defenders of critical infrastructure**

To give the organizations that defend the world's critical infrastructure a head start on securing their code, Anthropic set up a program with limited access in which those organizations apply Claude Mythos models to their own systems. Anthropic wrote on October 6, 2026 that it had launched the program earlier that year. Comcast and Booz Allen are among the participants, and the program is called Project Glasswing.